**The Kpler Connector for Claude**

Kpler supplies maritime and commodities intelligence, and its plugin in the Claude marketplace brings that intelligence into conversations with Claude. The plugin is an MCP (Model Context Protocol) connector, meaning that it exposes a set of named tools through which Claude reaches an outside system. Its marketplace listing carries the tagline "Explore Kpler's maritime and commodities intelligence."

The access that the connector grants runs in one direction. Claude can read Kpler's data, but every operation is read-only, and the connector cannot modify any data held in Kpler's systems.

According to the listing, seven areas of Kpler intelligence are within reach:

1. Analyst-verified trade flows
2. AIS (Automatic Identification System) vessel tracking
3. Port calls
4. Refinery operations
5. Freight markets
6. Compliance risk
7. Supply/demand balances

What changes for the user is the way a question gets asked. Rather than writing API calls or SQL, a person puts the question to Claude in plain English.

The listing is also specific about who the connector is for. It names four groups of professionals: analysts, traders, compliance officers, and operators. It adds a qualifier that applies to all four, namely that they already use Kpler day-to-day. The connector is therefore presented as another way into Kpler's data for existing Kpler users.